Suppose a shopping assistant tells a customer to apply a 25% discount before a $15 coupon, and the customer wonders why that order is cheaper. Showing a condensed account of Claude's reasoning ahead of the reply answers that question. The Claude API supports this through streaming thinking summaries: the application streams the response, prints the summary of Claude's thinking as it comes in, and prints the answer afterward. The pattern is stable and works on supported models, including `claude-opus-5-6` and `claude-sonnet-5-5`. When Claude skips thinking, the stream simply opens with the answer text.